**How do I manage access links for an event in the Zoom Events API?**

Use the five operations under the Event Access tag, as listed in the Events reference of the partner-built Zoom plugin in Anthropic's knowledge-work-plugins repository. They are spread over two paths:

```
/zoom_events/events/{eventId}/access_links
/zoom_events/events/{eventId}/access_links/{accessLinkId}
```

On the first path, GET (`getEventAccessLinks`) lists an event's access links and POST (`createEventAccessLink`) creates one. The second path addresses one link: GET (`GetEventAccessLink`) reads it, PATCH (`updateEventAccess`) updates it, and DELETE (`deleteEventAccessLink`) deletes it. Two of the operation IDs look alike: the list operation is `getEventAccessLinks`, plural with a lowercase g, while the single-link read is `GetEventAccessLink`, singular with a capital G.